**`suppressAlwaysAllowRule` in `canUseTool` (TypeScript Agent SDK)**

`suppressAlwaysAllowRule` is an optional boolean in the `options` argument of the TypeScript Agent SDK's `canUseTool` callback, the function that replaces the interactive permission prompt. A value of `true` tells the application not to offer a persistent always-allow choice for this request. The option requires Agent SDK v0.3.268 or later.

```typescript
suppressAlwaysAllowRule?: boolean;
```